"Account creation is blocked" is a message that Claude shows when a person authenticates through Google Workspace single sign-on (SSO) but Claude cannot find a matching provisioned account, as happens in an SSO/SCIM email mismatch on Enterprise plans and Console organizations using SCIM provisioning. When the organization has organization creation restricted, which is the recommended setting, the person is blocked entirely. Without that restriction, the person bypasses the organization and creates or lands on a free personal account rather than their provisioned seat.